An inventory tool at a bike shop asks an agent to check supplier files and report what needs reordering. The developer, Ilse, pulls the answer out of free text with regular expressions, and her parser breaks whenever the wording shifts.

Structured outputs in the Claude Agent SDK for TypeScript address this. Version 0.1.45 added the feature, which lets an agent return validated JSON that matches a schema the developer supplies. Ilse upgrades to 0.1.45 or later, describes the reorder report as a schema, and reads the fields from the returned JSON instead of scraping prose. The guide is at https://platform.claude.com/docs/en/agent-sdk/structured-outputs.

That same release, 0.1.45, added support for Microsoft Foundry, described at https://code.claude.com/docs/en/azure-ai-foundry, so it is also the version to look for when a team wants to use the SDK with Foundry.